**Should each `@beta_tool` function defend against unparseable JSON?**

*We have a dozen tools on the Claude API's streaming Python tool runner. Do I need parse-error handling in all twelve?*

No, one handler outside them covers it. The beta tool runner never calls your function on input that it cannot parse. A `ValueError` surfaces while you iterate the stream for that turn, so the `try` belongs around the entire runner loop.

```python
try:
    for stream in runner:
        for event in stream:
            ...
except ValueError:
    ...  # start a new runner from your mirrored history
```

Recovery means creating another runner with `client.beta.messages.tool_runner(..., stream=True)` and giving it a conversation history that you copied while iterating. This protection concerns unparseable input only. With eager input streaming enabled, the server no longer validates tool input.